After rechecking every field twice, Oren still can't get his nonprofit's staff into Claude through Okta, and he is about to send a one-line "it doesn't work" message. For problems with Okta single sign-on (SSO) on Team plans, Enterprise plans, or Console organizations, the place to turn is the Claude Support team, and the request should include two things: the organization's domain and a screenshot of the Okta SAML configuration. SAML is the recommended SSO method for the Claude app in Okta.

Oren captures the SAML configuration in the Okta Admin console, states the nonprofit's domain in his message, and attaches the image. For the full end-to-end flow, including domain verification and choosing a provisioning approach, the Help Center article "Set up single sign-on" is also available to him.